Keeping test spend under control while optimizing Claude API costs takes advance consent, since proving that a change saves money means calling the model and paying for those calls. One way is to state the expected cost before the baseline and before every lever's validation pass, and to get explicit approval each time. The alternative gathers all of those runs under one approval, which is known as a measurement budget.